Two properties of live event streaming in Anthropic's `ant` CLI set the order of a script's steps for a Claude Managed Agents session (beta). First, there is no replay: whatever the session emitted before the stream opened is not delivered on that stream. Second, connecting is silent, so launching the stream and sending immediately can still lose an event. The working order is to open the stream, wait briefly with `sleep 1`, and only afterward send the opening message. The command with both properties is:

```sh
ant beta:sessions:events stream --session-id "$SID"
```